**A file ID that worked last week now gives a 404 on download, and Messages calls that use it error out with no reply from Claude. Nobody deleted anything. Ideas?**

Check whether the file has passed its `expires_at`, the timestamp at which a Files API file with an expiration stops being usable. Both symptoms match. After that moment, downloading the content with `GET /v1/files/{file_id}/content` returns a 404 error, and a Messages request that references the file fails before inference, so the model never runs on it.

You can confirm this from the metadata, which remains readable for up to 30 days after expiry. In Python:

```python
file = client.files.retrieve_metadata(file_id)
print(file)
```

An `expires_at` in the past means the content is no longer retrievable through the API.